**Hash check on memory delete in Managed Agents: what's the parameter called?**

It's `expected_content_sha256`, and it is optional. DeleteMemory removes one text document from a Claude Managed Agents memory store through this endpoint:

```http
DELETE /v1/memory_stores/{memory_store_id}/memories/{memory_id}
anthropic-beta: agent-memory-2026-07-22
```

The name is easy to confuse with the update side. UpdateMemory takes its hash inside an object, `precondition: {"type": "content_sha256", "content_sha256": ...}`, and update is the only memory operation that accepts that object. A helper shared between updates and deletes therefore needs two forms: `precondition` for the update and `expected_content_sha256` for the delete. Both operations belong to the memory store beta, whose header the SDK adds on `client.beta.memory_stores.*` calls.